Ten rounds of one-change-at-a-time tuning can cover less ground than a single round, if what remains on a Claude-powered app's eval is a long tail of small failure dimensions that the tuned artifact says nothing about. The ordinary hill-climbing loop works serially and attends to the worst bucket first, so dimensions worth one or two cases each never come up for attention. Drafting minimal coverage for all of them in parallel and applying it together reaches them in one round, a move known as a breadth pass.